Not every Claude API response includes `anthropic-workspace-id`, the header that reports which workspace an API key or access token resolved to. Two situations leave it out. In the first, the credential doesn't resolve to any workspace, as happens on Admin API requests. In the second, the request fails before authentication completes, with a 401 error as one example. Code that logs this header should be ready for it to be missing in both cases.